A story-writing app on Claude Mythos 5.1 has a regenerate button, a rewind control and branching plot lines. Its developer, worried about losing the model's earlier reasoning, is about to disable all three.

They can stay. Preserved thinking on the Claude API compares the prefix, meaning the `system` prompt, the set of `tools` and every message before a `thinking` block. Several actions leave that prefix unchanged and are classed as tier 0, fine and not an edit:

- placing `cache_control` markers
- reordering the `tools` array
- server-side threshold compaction and context editing
- a retry
- a regenerate, rewind, restored checkpoint or branch
- editing and resubmitting the latest turn

The server-side features pass because the check compares the conversation as the client sent it. None of these items needs a fix, and the developer leaves them out of any report of breaks.